Status 429 (rate limit exceeded) and status 500 (server error) are failures of a Claude Messages API request, so Python code does not find them in `response.stop_reason`. With the Anthropic Python SDK they are handled by catching `anthropic.APIStatusError` and matching its `status_code`. Truncation is different: the call succeeds, and the check for `"max_tokens"` goes inside the `try` block.

```python
client = anthropic.Anthropic()

try:
    response = client.messages.create(
        model="claude-opus-5-6",
        max_tokens=1024,
        messages=[{"role": "user", "content": "Write a product description."}],
    )
    if response.stop_reason == "max_tokens":
        print("Output was cut off")
except anthropic.APIStatusError as e:
    match e.status_code:
        case 429:
            print("Rate limited")
        case 500:
            print("The server failed")
```